There are two moments in a Claude API message batch when PHP code can supply a `betas:` argument: at creation, on `create()`, and at result time, on `resultsStream()`. Nothing has to be renamed to get there, because the Claude PHP SDK's beta batch namespace uses the same names as the non-beta one. The call path gains `->beta` after the client and becomes `$client->beta->messages->batches`.

```php
$batches = $client->beta->messages->batches;

$batch = $batches->create(requests: $requests, betas: $betas);
// Poll $batches->retrieve($batch->id) until processingStatus === 'ended'.
$entries = $batches->resultsStream($batch->id, betas: $betas);
```